A warehouse supervisor at a toy distributor turned down a planner's ask for more Claude budget by mistake. The developer of the company's admin panel is asked whether the planner is now stuck for the month.

The planner is not stuck. In the Spend Limits API, which serves Claude Enterprise organizations only, such an ask is a spend limit increase request, and the status `denied` means that an admin declined it. Its `spend_summary` field is `null`, and the status is terminal, so that particular request stays denied. Two paths remain. The planner can send a new request in claude.ai right away, since only a `pending` request blocks a new one. An admin can also raise the limit directly at any time, as in this Python SDK call, which needs the `write:spend_limits` scope and takes the amount in cents for USD:

```python
client = anthropic.Anthropic()

client.beta.organization.spend_limits.set(
    scope={"type": "user", "user_id": "user_01AbCdEfGh"}, amount="75000"
)
```